**Where space-separated rules in your settings come from**

Claude Code understands both `Bash(ls *)` and `Bash(ls:*)` as a trailing wildcard on a Bash permission rule, but a rule it generates for an approved command prefix looks like the first. You may therefore find entries with a space before the `*` that you never typed. The permission dialog produces that space-separated form when you approve a command prefix by choosing "Yes, and don't ask again".